**Weird one: I'm viewing a subagent, I run `/clear`, hit Down and Enter, and it answers No. Did I break something?**

Nothing is broken. Claude Code 2.1.331 reordered those questions so that Yes is listed first. The selection still starts on No, which means pressing Down and then Enter now answers No.

The reordering covers `/clear`, `/compact` and `/rewind` in a subagent's view, plus the question about stopping auto-connect in `/ide`. If your fingers are used to Down then Enter on any of these, look at which option is highlighted before you confirm.